**Design note: a weekly digest of administrative changes from Claude Enterprise audit logs**

This digest summarizes organization-level events from a Claude Enterprise audit log export in three sections. Each line draws on the event's name and its event info, the extra details recorded for that event type.

**Membership.** The section counts `org_user_invite_sent`, `org_user_invite_re_sent`, `org_user_invite_accepted`, `org_user_invite_rejected`, `org_user_invite_deleted` and `org_user_deleted`. The templates differ because the event info does. `invited_role` comes with the accepted, rejected, re-sent and deleted invite events. `invited_email_address` comes with re-sent and deleted invites, and `invite_uuid` comes with re-sent invites.

**Single sign-on (SSO) and JIT.** `org_sso_add_initiated` marks an attempt to add SSO. `org_sso_toggled` reports through `sso_enforced` whether SSO is enforced, and `org_jit_toggled` records JIT being toggled for the organization. Three events act on the `sso_connection` entity: `org_sso_connection_activated`, `org_sso_connection_deactivated` and `org_sso_connection_deleted`.

**Sensitivity labels.** Two events, both with a date added of 2026-11-23, track the organization's list of blocked labels:

- `org_sensitivity_label_blocked` means a label joined the list. It carries `entra_tenant_id` (the Microsoft Entra tenant), `label_id`, `signer_oid_hash` (a hash identifying the Microsoft account that signed in) and `role_template_id` (that account's Microsoft Entra role).
- `org_sensitivity_label_unblocked` means a label left the list, and carries `entra_tenant_id` and `label_id`.

The digest words the second event as "label removed from blocked labels" and doesn't call it a manual unblock, because the event is also recorded when the label's tenant was disconnected.